**`granted_at` is later than the day the Plugin was shared**

*I remember my teammate sharing a Plugin with me months ago, but the API shows a date from last week. Is the timestamp wrong?*

Probably not. In the Claude Plugins API for Claude Enterprise organizations, `granted_at` on a PluginShare records when the share was given. If the share's role is later changed in claude.ai, however, the share is re-granted and `granted_at` carries the time of that change.

A recent date can therefore reflect a role change on an older share, so don't treat the field as proof of when a Plugin was first shared. `GET /v1/organizations/plugins/{plugin_id}/shares` lists the most recently granted shares first.